# The three resources of the Amazon Bedrock Memory Stores API

Claude Managed Agents for Amazon Bedrock includes a beta Memory Stores API whose paths all begin with `/anthropic/v1/memory_stores`. It deals with three kinds of resource: the memory store, the memories held inside a store, and memory versions. Memories and memory versions are always addressed through the store they belong to, so their paths contain a `{memory_store_id}`.

Each resource has a collection path. For stores, that path is the root itself: a POST to `/anthropic/v1/memory_stores` creates a memory store, and a GET to the same address lists the stores. Memories follow the same pattern one level down, at `/anthropic/v1/memory_stores/{memory_store_id}/memories`, where POST creates a memory and GET lists the memories of that store. The collection for versions is `/anthropic/v1/memory_stores/{memory_store_id}/memory_versions`. A GET there lists versions, and appending a `{memory_version_id}` retrieves one of them.

```
POST /anthropic/v1/memory_stores
GET  /anthropic/v1/memory_stores
POST /anthropic/v1/memory_stores/{memory_store_id}/memories
GET  /anthropic/v1/memory_stores/{memory_store_id}/memories
GET  /anthropic/v1/memory_stores/{memory_store_id}/memory_versions
GET  /anthropic/v1/memory_stores/{memory_store_id}/memory_versions/{memory_version_id}
```

The `memory_versions` segment comes directly after the store's identifier, beside `memories`, and the version paths contain no `{memory_id}`.

Where the memories are kept is described by the store's backend. The type `BetaManagedAgentsMemoryStoreBackend` is defined as `BetaManagedAgentsManagedMemoryStoreBackend`, an object with `type: "managed"`. Under this backend the service manages the memories. The user does not supply an S3 bucket, and nothing is mounted in the sandbox.